A single afternoon was all a freelance graphic designer needed to launch a business, according to Dainius Kavoliunas of Hostinger, who said a traditional developer would have meant thousands of dollars and weeks of work. The designer had described a minimalist portfolio with a shop for art prints. Claude helped produce the e-commerce site, including its product gallery and integrated payment gateway, within minutes. The tool the designer used was Hostinger Horizons, as recounted in Anthropic's case study.